**Q: We turned off Allow network egress, yet Claude still searches the web in Cowork and connectors still work. Is the toggle broken?**

It's working as designed. The **Allow network egress** toggle, under **Code execution** in **Organization settings > Capabilities**, limits the virtual machine (VM) where Cowork (local mode) in Claude Desktop runs shell commands. It applies to code execution in chat as well, so turning it off affects both.

Web search and connectors don't go through the VM, which is why the toggle doesn't limit them. Web search has its own control: an Owner can turn off the **Web search** toggle under **Data sources** on the same **Capabilities** page, which disables it for the whole organization in chat and Cowork.